A bookshop owner sends a weekly newsletter and wonders whether it sells anything and whether her list is growing or shrinking. The growth-pulse skill in Anthropic's Small Business plugin uses Mailchimp to cover email as a channel, with three pulls:

- Campaign return comes from campaign analytics with revenue attribution: opens, clicks and attributed revenue per campaign.
- Channel trend comes from e-commerce analytics, for the email-attributed slice of revenue.
- Lead volume comes from audience-growth analytics, meaning subscribers added and lost in the period.

The first two address whether her newsletter sells, and the third shows how her list moved. Attributed revenue is the revenue Mailchimp credits to email, so growth-pulse treats it as Mailchimp's claim and reports it as the email channel's own number rather than blending it with other figures.